**Q: What does "I can't watch the branch with git alone" mean? I assumed my git install was broken, but pushing by hand works fine.**

The message is about the GitHub CLI sign-in. A watch is the ongoing work that Claude does on a pull request from your Claude Code session after `/ship` or `/steward`. This message, like `I can't watch this branch:`, means that none of your checkout's remotes is on a GitHub host that `gh` is signed in to.

On GitHub Enterprise, run this in your shell and then run the command again:

```bash
gh auth login --hostname HOST
```

If your repository is on another host, the message or the lines above it tell you what to fix, such as pushing the branch first.